Marcus is the overnight analyst at a payments firm, and by the time he sits down the warnings have piled up with no hint of which ones deserve his attention first. Anthropic's post "Preparing your security program for AI-accelerated offense" advises putting a model at the front of the alert queue, so that every inbound alert gets an automated first-pass investigation before a human sees it. The post calls this a "triage agent". It has read-only access to the Security Information and Event Management (SIEM) platform and a well-scoped set of query tools. With those, it can direct attention to the alerts that most need human judgement. Marcus would still make the calls, but each alert would reach him already investigated once. The post lists this among its ways to shorten incident response time.